Grace coordinates a university's open day, and this year the admissions talk will be a Zoom webinar embedded on the school's site for a very big audience. She asks the web team what to settle in advance so that it stays orderly.

The Meeting SDK webinars reference in the Zoom plugin (anthropics/knowledge-work-plugins) gives four best practices for large webinars. First, disable attendee video, which is already the default for webinars. Second, use Q&A instead of chat, because it is more organized for large audiences. Third, pre-register attendees for better tracking and control. Fourth, test with a practice session, a rehearsal that hosts can run before the webinar starts, to verify the setup before going live.

For Grace, the first item needs no change. The team directs prospective students' questions to Q&A, sets up registration beforehand, and schedules a practice session with the speakers.